**A `compaction` block in a refused message thread response**

A `compaction` block inside a response with `stop_reason: "refusal"` changes what the refusal means on a Claude API message thread, the beta feature that stores a conversation on the server between requests. In this case the thing refused was the compaction summary, and the API stored nothing. The ordinary refusal procedure, which is to start a new thread that leaves out or rephrases the turn that led to the refusal, therefore does not apply to this response.